**It worked on Claude Haiku 5.5 and fails with a 400 on Claude Sonnet 5.5**

A request that obliges Claude to call a tool can succeed on Claude Haiku 5.5 and come back as a 400 error once the model changes. The cause is a `tool_choice` of type `any` or `tool`, known as forced tool use. Claude Sonnet 5.5 and Claude Sonnet 5.6 don't accept it. Neither do Claude Mythos 5.1, Claude Mythos 5.2, Claude Fable 5.1, Claude Fable 5.2, Claude Opus 5.5 or Claude Opus 5.6, which brings the Claude API models with this restriction to eight.